**I blocked a site in my managed agent's web tool config, yet text from that site still turned up in the session. How?**

It may have come from a copy hosted elsewhere. In Claude Managed Agents (beta), `blocked_domains` stops the hosts you name and their subdomains, and nothing beyond them. Web archives, caches, mirrors, and related domains that you never listed can deliver the same content to the agent. For that reason a blocklist shouldn't be your security control on `web_search` or `web_fetch`. Switch to `allowed_domains` and name the hosts you trust. If you're searching your code for the blocklist field, it is `blockedDomains` in the Java and PHP SDKs and `BlockedDomains` in C# and Go.